Tomasz writes backend services and moves between tools during the day: a terminal in the morning, VS Code after lunch, and a JetBrains IDE for an older codebase. He has been planning to copy his Claude Code preferences into each tool one by one.

The copying is unnecessary. Claude Code in the terminal, the VS Code extension, the JetBrains extension and the desktop app all read the same settings files on his machine. These are JSON files such as `~/.claude/settings.json`, so he keeps one set for all four.

Cloud sessions are the exception. A Claude Code cloud session runs on a different machine and reads only some of the settings files. His personal `~/.claude/settings.json` does not reach it, while a project's `.claude/settings.json` does once it is committed to version control.